**A quick check from the terminal**

Aisha is on call for a meal-kit company. An alert names one execution of the team's deployed agent, and she has only a shell, an Anthropic API key and the identifier from the alert. She wants to know whether that execution got as far as creating a session.

Get Deployment Run, a beta Claude API endpoint for Managed Agents, answers this with one request. A deployment run is the record of a single deployment execution, including session creation success or failure. Aisha sets `DEPLOYMENT_RUN_ID` and `ANTHROPIC_API_KEY`, then runs:

```bash
curl https://api.anthropic.com/v1/deployment_runs/$DEPLOYMENT_RUN_ID \
    -H 'anthropic-version: 2026-10-21' \
    -H 'anthropic-beta: managed-agents-2026-04-01' \
    -H "Authorization: Bearer $ANTHROPIC_API_KEY"
```

This form targets `api.anthropic.com` and passes the key as a bearer token. Claude Platform on AWS and Google Cloud (Anthropic managed) use different URLs and authentication. The result does not track the session's lifecycle.